The course code column is blank from top to bottom in a language school's new Claude spend report, although teachers were asked to label their conversations. A few blanks would be normal; a wholly empty column points to setup.

For a Usage and Cost Analytics API report (beta, header `analytics-usage-cost-2026-08-24`) where no row has a `tags.claude_apps` value, which is the chat and session tag, the developer works through three checks:

1. The request groups by `tags.claude_apps[<key>]`, with the school's tag key in place of `<key>`.
2. The code reads the value from `claude_apps`, spelling the tag key as it's stored.
3. The tag is allowed on chats and sessions.

After these are fixed, some rows can still be `null`. That remainder is expected, even for a required tag.